When a buyer or champion leaves a watched account, the follow-up is a note on the account plus a check of its buying committee through account-research. A spike in intent or engagement leads elsewhere: either account-research on the account, or compose-outreach to draft a message to the person who is engaging. Both handoffs to those skills come from the next-step list of the watchlist skill in the Common Room plugin for Claude.